When a C++ listener class for the Zoom Windows Meeting SDK declares a method whose signature differs from the SDK interface, the remedy is to take the declaration straight from the SDK header file. Check the return type, the order of the parameters, whether each parameter is a pointer (`*`) or a reference (`&`), and every `const` qualifier. The partner-built Zoom plugin in anthropics/knowledge-work-plugins gives this advice in its Virtual Method Implementation Guide, where a signature mismatch of this kind is named as the cause of the compiler error "No suitable user-defined conversion".